**Worked example: sharing a live artifact from Claude Cowork**

Priya built a project tracker in Claude Cowork in July 2026. Because it predates August 19, 2026, it is a live artifact, which can be opened and shared but not edited in place.

She wants Marco and Lena, two teammates, to see it, and looks for a way to name them as recipients. Live artifacts have no per-person recipient selection, so she sends them the link, knowing that anyone in her organization who has it can open the tracker. An outside agency also asks for a look, but live artifact sharing stays inside the organization, with no external or public links.

Marco opens the link because he knows and trusts Priya. A shared live artifact should be opened only when it comes from a trusted person, and someone else's artifact should be treated like a file from an unknown sender.

The tracker loads for Marco through his own connectors and data sources, since a shared live artifact uses the viewer's access and not the sharer's. Lena lacks access to one of the underlying data sources, so that part of the tracker shows her an error instead of Priya's data.

Later Priya needs a new column. She republishes the tracker as a new artifact, and because she had already shared it, the dialog shows its existing link. Marco and Lena see the new version at that same link, and she doesn't need to send another.